**Subagent progress summaries (Claude Code 2.1.318)**

Subagent progress summaries work differently in some setups as of Claude Code 2.1.318. The change applies on Bedrock, Vertex and Foundry, and also when telemetry is off. In those setups, if the prompt cache is cold, a summary can now wait as long as 5 minutes for the subagent's pending response.